On a Claude plugin's page, a connector labeled **Runs in each session**, or one set apart from the rest, won't be usable in a chat conversation. It launches a program on a machine (your own computer or a cloud one, for example) where other connectors contact an internet service. To use it, work in Claude Code, or in the desktop app with a Cowork session running on your computer. This kind is called a local connector.